**Changing the scope, server URL or tenant of an agent's grant**

Requesting different OAuth scopes, pointing at another MCP server URL, or switching accounts can't be done by editing an existing workload authorization grant credential in a Claude Managed Agents vault (beta). Write down the present settings, since `issuer`, `aud_tenant` and `scope` are empty after archiving. Next, archive or delete the old credential and create its replacement. The reason is that everything inside `auth` on a `wag` credential is immutable; in-place updates cover `metadata` and `display_name`.